**Three `storage_` codes on an EFS attach**

`storage_not_attachable`, `storage_profile_mismatch` and `storage_verification_failed` are Admin API attach errors about the Google Cloud Storage bucket in Enterprise Frontier Safeguards (EFS, beta).

* `storage_not_attachable`: the bucket isn't activated, or `external_storage_id` names no External Storage (Anthropic's bucket record) in your organization. Fix that and resend. For another reason in `message`, contact your account team.
* `storage_profile_mismatch`: bucket and workspace need the same user profile, or none. Follow the `message`.
* `storage_verification_failed`: follow `error.details.failed_checks`.

After a verification failure, or a refusal on save in the Claude Console, contact your Anthropic account team before adding another bucket.